**`only` in web_fetch `url_sources`**

`only` appears under both `client_tool_results` and `server_tool_results` in `anthropic_beta_agent`, the data source for a Managed Agents agent in the Anthropic Terraform provider (public beta). Its `tools` list names the tools whose results contribute URLs that the web_fetch tool may fetch. Between 1 and 128 entries are accepted, each with a different name. An empty list is rejected; "none" is used to allow no tool's results.

```
tools.agent_toolset_20260401.configs.web_fetch.url_sources.client_tool_results.only.tools
tools.agent_toolset_20260401.configs.web_fetch.url_sources.server_tool_results.only.tools
```